**The `default` and `slack_default` levels under `sources`**

`default` and `slack_default` are two of the six settings levels under `sources.guest_policy` and `sources.instructions` in the `anthropic_beta_claude_tag_slack_channel` data source of the Anthropic Terraform provider (public beta). The data source reads a Slack channel set up for Claude Tag, and `sources` tells which level a setting comes from. Neither of these two levels lists any attribute of its own. The other four, `slack_channel`, `slack_parent_channel`, `slack_workspace` and `slack_grid_channel`, carry identifiers. The levels without attributes are:

```
sources.guest_policy.default
sources.guest_policy.slack_default
sources.instructions.default
sources.instructions.slack_default
```